# Troubleshooting: requests refused after removing Anthropic's bucket access

**Applies to:** workspaces that use Enterprise Frontier Safeguards (EFS, in beta) with customer-owned storage, where data is kept in an Amazon S3 or Google Cloud Storage bucket in your own cloud account.

**Symptom.** Someone removed Anthropic's access to the bucket, and requests in the workspace are now being refused.

**Likely cause.** You are allowed to remove Anthropic's access, but it has a consequence for Sealed Safety Data, the encrypted record of prompts, responses, and model reasoning. Requests in the affected workspace may be refused until Anthropic has access again.

**What to check on Amazon S3.** You created the bucket, an encryption key, and roles. The key's job is to encrypt the bucket, and the roles are what let Anthropic in, so start with the roles. Your AWS CloudTrail logs help here, because your account records every occasion on which Anthropic assumes one of those roles.

**What to check on Google Cloud Storage.** Your setup has four parts: the bucket, an encryption key that encrypts it, custom roles, and grants to Anthropic's accounts. Anthropic's access comes from the grants, so confirm that they are still in place.

**Resolution.** If the removal was a mistake, restore the access. If you intend to leave the bucket, use the "Stop using your bucket" steps for your storage type and carry them out in the order given.